"Claude for the financial industry" is a guide that Anthropic publishes on claude.com, and it is written for financial firms. The guide does three things: it walks through each product, it offers customer examples drawn from across the financial industry, and it gives tips on how a firm can roll out Claude internally.